Two workspace names appear in a message that Anthropic sent to a crop-advisory startup's security lead, so she tells only those two teams about the key problem. An hour later, a third team reports errors.

When a customer-managed encryption key (CMEK) fails or recovers, Anthropic usually emails the organization members who can manage encryption keys, alongside the `external_key.failed` and `external_key.recovered` organization webhook events (beta, Claude API). The failure email names workspaces that the key management service recently refused, and that list might be incomplete. "Usually" matters too: the email isn't guaranteed.

To get the full set, she lists workspaces with `include_default=true`, picks out every one whose `external_key_id` equals the key's ID, and sends a Messages API request in each with an API key that can act there.